An app that wants raw video frames from the Zoom Video SDK for Windows, and wants to know when raw data switches on or off, implements two pure virtual methods. Frames arrive as `YUVRawDataI420*` pointers in `onRawDataFrameReceived`. Status changes arrive in `onRawDataStatusChanged` as a `RawDataStatus` value, which is either `RawData_On` or `RawData_Off`. The partner-built Zoom plugin (anthropics/knowledge-work-plugins) records both methods under the interface `IZoomVideoSDKRawDataPipeDelegate`.

```cpp
// IZoomVideoSDKRawDataPipeDelegate
virtual void onRawDataFrameReceived(YUVRawDataI420* data) = 0;
virtual void onRawDataStatusChanged(RawDataStatus status) = 0;
```